The classification recipe from Anthropic describes in detail an approach that has been shown to improve Claude classification performance from 71 percent accuracy to 93 percent accuracy. In this approach, a vector database performs similarity searches over a dataset of examples and retrieves the most relevant ones for a given query. It applies to ticket routing when support requests are highly variable. The recipe is at https://platform.claude.com/cookbook/capabilities-classification-guide.